**Who controls the encryption key for an EFS bucket: Anthropic or us?**

You do. The Enterprise Frontier Safeguards (EFS) Terraform setup creates a symmetric encrypt/decrypt KMS key administered by the root of the AWS account that owns the bucket. Rotation is enabled, the deletion window is 30 days, and S3 may use the key to encrypt inventory reports.

That control extends to powerful users in the account. Anyone there who can create IAM roles, or who has wide S3 and KMS rights, can read transcripts, review files and file metadata, delete files and cut off Anthropic's access. Weigh that before sharing the account.